`migrate`, `cma-server` and `sandbox` are the three names to pass to `docker compose logs` when troubleshooting the self-hosted Claude Managed Agents Compose stack for development. Each covers a different kind of failure. `migrate` applies when the server never comes up. `cma-server` is the server's own log, for a readiness check stuck at `degraded`, turns that all fail, or a failed `database` check. `sandbox` belongs to the workers that run sandbox containers.

```bash
docker compose logs migrate
docker compose logs -f cma-server
docker compose logs sandbox
```